An investment club's newsletter bot, built on Claude, fetches share prices before writing its summary. When saving test transcripts, the developer folds each lookup into the assistant's text as "(called price tool)", which loses both the arguments and the reasoning behind the call.

Trace files for the claude-api skill's eval report (the per-case transcripts at `traces/<id>_rep<k>.json`) give each tool call a separate turn:

```json
{"role": "tool_call", "name": "get_quote",
 "content": "{\n  \"symbol\": \"AAPL\"\n}",
 "thinking": "Need the current price."}
```

`name` identifies the tool. `content` holds the arguments, pretty-printed and stored as a string, which explains the escaped quotes and newlines. `thinking` is optional and carries the extended thinking that preceded the call. The tool's output is kept out of this turn and follows as a separate `tool_result` turn.